How does one Terraform provider reach three different cloud offerings of Claude? A single argument selects the target. Resources on Claude Managed Agents on Amazon Bedrock call for the value `"bedrock"`, resources on Claude Platform on AWS call for `"aws"`, and resources on Claude Models on Google Cloud (Anthropic managed) call for `"google_cloud"`. That argument is `platform`, written inside the Anthropic provider's `provider "anthropic"` block. Every other argument the block accepts is listed in the Terraform Registry under `anthropics/anthropic`.

```hcl
provider "anthropic" {
  platform       = "bedrock"
  aws_region     = "us-east-1"
  aws_account_id = "123456789012"
}
```